On the first day of a brand-new project, a mobile developer named Jin asks Claude Code for a rule that warns about debug output. The rule file never gets written.

The hookify plugin in Anthropic's claude-plugins-official repository lists four steps in its `/hookify` command file for the case where rule file creation fails:

1. Check the current working directory with `pwd`.
2. Ensure the `.claude/` directory exists, creating it with `mkdir` if needed.
3. Use an absolute path if needed: `{cwd}/.claude/hookify.{name}.local.md`.
4. Verify the file was created with Glob or `ls`.

These steps center on location, since hookify rule files belong in the `.claude/` folder of the current working directory. In Jin's new project that folder does not exist yet, so the second step applies:

```bash
pwd
mkdir -p .claude
```

After the rule is written again, listing the folder with `ls` confirms that the file is there.